Latency in ms and packet loss as a percentage are the figures that the Zoom plugin's Service Quality Monitoring example for the Meeting SDK for Windows prints. They come from the `latency` and `packetLossAvg` fields of an `ASVSessionStatisticInfo` struct. The example shows latency for video, audio and share, and packet loss for video. One struct per media type is declared and then filled by `QueryVideoStatisticInfo`, `QueryAudioStatisticInfo` or `QueryShareStatisticInfo`. All three methods are called on `statsSettings`, a pointer to `IStatisticSettingContext`.

```cpp
ASVSessionStatisticInfo audioInfo;
statsSettings->QueryAudioStatisticInfo(audioInfo);
std::cout << "Audio latency: " << audioInfo.latency << "ms" << std::endl;

ASVSessionStatisticInfo shareInfo;
statsSettings->QueryShareStatisticInfo(shareInfo);
std::cout << "Share latency: " << shareInfo.latency << "ms" << std::endl;
```